Ingrid, a senior backend engineer, will not trust an automated diagnosis she can't check herself. The claude-tag-oncall plugin's README describes a way of working that suits her: use the `incident-investigate` skill on real incidents and alerts with a person working alongside @Claude. It advises starting in incident channels, the short-lived Slack channels opened per incident. In the team's standing monitoring channel, the way in is to reply under whatever raised the issue, whether an alert bot's post or a person's own report. Each finding includes a query or link. Ingrid runs that query or opens that link and compares it against what she would have checked herself. When she agrees with a proposed fix, she confirms it and lets the skill carry it out.